Code review has started on a spreadsheet add-on called SheetPulse, which pulls daily Claude Code usage into a team's workbook. The reviewer notices that its requests don't say which application is sending them and asks whether they should.

For integrations built on the Claude Code Analytics API, setting a User-Agent header is recommended because it helps Anthropic understand usage patterns. The form is an app name, a version and a URL:

```text
User-Agent: YourApp/1.0.0 (https://example.com)
```

The author adds it next to the version header and the Admin API key that authenticates the call on the Claude API:

```bash cURL
curl "https://api.anthropic.com/v1/organizations/usage_report/claude_code?\
starting_at=2025-09-08" \
  -H "anthropic-version: 2026-10-21" \
  -H "x-api-key: $ANTHROPIC_ADMIN_KEY" \
  -H "User-Agent: SheetPulse/1.0.0 (https://example.com)"
```